How many model packages does a plain, non-beta Messages request to the Claude API draw on in Java for its request, model, response and stop reason types? Just one. The Java SDK defines `MessageCreateParams` (request), `Model`, `Message` (response) and `StopReason` together in `com.anthropic.models.messages`. That holds for calls made with `client.messages()`. Calls through `client.beta().messages()` use `com.anthropic.models.beta.messages` instead, which has a separate `MessageCreateParams` of its own.